**Q: As an estimator I trust schedules over scaling off a drawing. I assume the proposal-builder skill in Anthropic's Small Business plugin does the same? And what about items marked NIC?**

Your assumption is right. The skill tells Claude to take quantities from a drawing's schedules and legends, and not to get them by measuring the drawing. If there is no schedule and items have to be counted, Claude is told to say so and to state the count as an assumption.

Anything marked "by others" or "NIC" is treated as a scope boundary. The skill has Claude note those items and carry them verbatim into the part of the proposal that lists what is not included.